Because Claude API federation rules for Google Cloud compare the `email` claim, the identity token has to be requested in a form that contains it. There are two ways under Workload Identity Federation (WIF). With the gcloud CLI, add `--include-email`:

```bash
gcloud auth print-identity-token \
  --audiences="https://api.anthropic.com" \
  --include-email
```

When the workload calls the Google Cloud metadata server instead, the counterpart is adding `format=full` to the query string beside the `audience` parameter.